A reader new to a company needs its activity, business model, geographic presence and size (revenue, employees, customers), with the activity put in plain English. That reader also needs its past: who founded it and when, why and where, its major milestones in order, strategic pivots, key acquisitions, and what happened in the last 1-2 years. The Task 1 (Company Research) document of the initiating-coverage skill in Anthropic's financial-services GitHub repository assigns the first set to Company Overview and the second to Company History.